Priya coaches a community rowing club whose members post in Slack about practice times, boat repairs and carpools. Before asking for a recap, she wanted to know how far back the assistant would look, since the channel has years of history.

The answer is in step two of the `summarize-channel` command from the partner-built Slack plugin, which lives in Anthropic's GitHub repository anthropics/knowledge-work-plugins. Once `slack_search_channels` has returned the channel ID, the command tells Claude to use the `slack_read_channel` tool to read recent messages from that channel. The default limit is 100 messages. The command is described as "Summarize recent activity in a Slack channel", so its focus is what was posted lately. With the default in place, Priya's recap is built from up to 100 recent channel messages, plus the contents of any threads with replies attached to them.